A team that already owns a Google Cloud KMS key can skip key creation and reuse it to protect Claude data. Labeling comes first: set `anthropic-org-<ORGANIZATION_UUID>` to `true` on the key, substituting the Anthropic organization ID in lowercase. After that, the team gives Anthropic's service account the `roles/cloudkms.cryptoKeyEncrypterDecrypter` and `roles/cloudkms.viewer` roles on that key. The key is then ready to be added in Claude as a customer-managed encryption key (CMEK).